**Reviewing a pull request that converts our plain Claude compaction loop to one that preserves recent turns. What should the diff touch, and what should it leave alone?**

Keep-tail compaction (beta on the Claude API, header `compact-2026-09-04`) changes two things in the standard on-demand compaction loop.

The first is the compaction request. The standard loop sends the whole history, while the keep-tail version sends only the older messages. The second is the swap. The standard loop replaces the entire history with the returned message, while the keep-tail version builds the new history from the returned message followed by the kept turns.

The `stop_reason` check, the rules for continuing from the summary and every request after the swap should stay as they were.